Someone deleted a session last week but still wants a file that it produced, and the cluster is about to move off release 0.16.0 or an earlier one. In self-hosted Claude Managed Agents on Kubernetes, that upgrade can erase the file for good, and sessions lost in a restore are equally exposed. While the old release still runs, use the dispatcher's log (the dispatcher manages an environment's sandboxes) to identify the sessions, then copy from their `/workspace` volumes with Kubernetes tools of your own.